**Troubleshooting: an Anthropic reporting key does not reach the data you want**

**Symptom: a key starting with `sk-ant-admin01-` cannot call the Claude Enterprise Analytics API.**
That prefix marks a Console Admin API key. It is the correct credential for the Claude Code Analytics API, where Claude Platform organizations read data on Claude Code sessions, code changes, and tool usage. It has no access to the Claude Enterprise Analytics API, which exposes engagement, adoption, and cost endpoints to Claude Enterprise organizations. Ask the primary owner to create an Analytics API key on the API settings page in claude.ai (**API** under **Organization settings**). An Analytics API key is an Enterprise Admin API key that carries the `read:analytics` scope.

**Symptom: you want token counts and spending, and you are unsure which product analytics API to query.**
Switch to the Usage and Cost Analytics API, which tracks token usage and costs for an organization. It is available whether the organization is on Claude Console or Claude Enterprise. A Claude Enterprise team that already holds an Analytics API key can use that same key with it.

**Symptom: you are looking for audit data among the analytics endpoints.**
Audit and compliance data is served by a different interface, the Compliance API. It uses its own key types, so set up Compliance API access as a separate step.

**Symptom: an Analytics API key cannot call Admin API endpoints for members or invites.**
The `read:analytics` scope does not cover those endpoints. An Enterprise Admin API key needs other scopes to call them.